**The hour-long write window of a worker's token**

For as long as an hour after a pause on a self-hosted Claude Managed Agents server, stored memory may still change. Seeing `paused` on the agent doesn't rule this out, because the token held by the worker keeps its ability to write to memory stores. Work through the complete procedure for stopping the sandbox, skipping no step, and then review what changed with a memory audit.